**Practice problems: tool overhead on Claude Opus models**

A Claude API request with at least one tool receives an automatic tool use system prompt. Its size in tokens varies by model and by `tool_choice`:

| Model | `auto`, `none` | `any`, `tool` |
| --- | --- | --- |
| Opus 5.6 | 285 | not listed |
| Opus 5.5 | 286 | not listed |
| Opus 5 | 286 | 406 |
| Opus 4.8 | 290 | 410 |
| Opus 4.7 | 675 | 804 |
| Opus 4.6 | 497 | 589 |
| Opus 4.5 | 496 | 588 |
| Opus 4.1, Opus 4 | 313 | 315 |

Opus 4.1 is retired except on Claude Models on Google Cloud (Google managed) and Bedrock. Opus 4 is retired except on Claude Models on Google Cloud (Google managed).

The bash tool's definition adds input tokens on top of this prompt: 325 on Claude 4.7 and later models and Claude Mythos Preview, and 244 on Claude 4.6 and earlier models.

**Problem 1.** Find the fixed overhead for bash on Opus 4.7 with `any`.
*Answer:* 804 + 325 = 1,129 tokens. Opus 4.7 has the largest system prompt counts of any listed Claude model.

**Problem 2.** A bash request with `auto` moves from Opus 4.6 to Opus 4.8. How does the overhead change?
*Answer:* It falls from 497 + 244 = 741 to 290 + 325 = 615 tokens, although the bash definition itself grows.

**Problem 3.** How much does switching from `none` to `tool` add on Opus 5?
*Answer:* 406 − 286 = 120 tokens.

**Problem 4.** What does an Opus 4.5 request with no `tools` and a tool choice of `none` add?
*Answer:* 0 tokens. The 496 figure applies only when a tool is provided.